**Q: Who said "trust becomes the standard" about AI, and what was the point?**

That was Rob Fauber, President and Chief Executive Officer of Moody's. His full sentence was: "As AI becomes the interface for decisions, trust becomes the standard." He followed it with a claim about his own company, saying that Moody's decision-grade connected intelligence is key to unlocking AI for high-stakes credit and compliance decision-making. The quotation appears in Anthropic's guide "Claude for the financial industry," alongside its account of Moody's building an MCP application that brings the firm's credit analysis and compliance agents into Claude's environment.